Section 2 of the claude-code-playground Individual Contributor License Agreement (CLA) v2.2 is the Grant of Copyright License. Subject to the agreement's terms, the contributor grants Anthropic, PBC and recipients of software it distributes a perpetual, worldwide, non-exclusive, no-charge, royalty-free, irrevocable copyright license. The license permits them to reproduce, prepare derivative works of, publicly display, publicly perform, sublicense and distribute the contributions and such derivative works.